A network administrator at a hospital supply company is asked to let Claude reach an internal inventory tool served over MCP (Model Context Protocol). His first question is what software has to run on the company's side and which firewall rules he would need to change for incoming traffic.

With MCP Tunnels, which is in private beta, the organization deploys two components. One is cloudflared, Cloudflare's tunnel agent. The other is the MCP Gateway, which Anthropic provides. The answer about incoming traffic is that nothing changes: cloudflared opens an outbound-only connection to Cloudflare's edge, so no inbound ports have to be opened and the firewall stays closed to outside connections. When Claude needs one of the internal MCP servers, its request travels through that tunnel and reaches the MCP Gateway.